A junior lawyer is looking at a feature that uses the same records for three different purposes, and she wonders whether one legal justification can be written down once for all of them.

The pia-generation skill in Anthropic's claude-for-legal privacy-legal plugin works purpose by purpose. Under regimes that require an identified lawful basis for processing, such as GDPR and UK GDPR, it tells Claude to identify the basis for each purpose in the Privacy Impact Assessment (PIA). The choices it lists are contract, legitimate interest, consent, legal obligation, vital interests, public task, or other.

Naming the basis is only part of the job. Claude is also told to research the specific requirements and any balancing-test or consent-standard expectations, and to cite controlling authority. Where such a regime applies, her three purposes each get their own identified basis.